**T9: file-association or handler registration**

T9 is a threat in the sample refined threat model of the Claude Cookbook recipe "The vulnerability detection agent" (April 22, 2026; Python Claude Agent SDK; claude-opus-4-7). It describes the case where the demo CLI `canary` is, or becomes, the registered handler for a file extension or MIME type, so that double-clicking a download invokes it. The agent rated the impact critical. It marked the likelihood as unknown without deployment configuration and flagged the item for the owner.